**Q: I'm writing a little Python agent that creates files and runs commands. How do I let it read, write, use the shell and have its edits accepted without approval each time?**

Combine two options of `ClaudeAgentOptions` in the Claude Agent SDK for Python. `allowed_tools` auto-approves the tools you name, and `permission_mode='acceptEdits'` auto-accepts file edits:

```python
import anyio
from claude_agent_sdk import query, ClaudeAgentOptions

options = ClaudeAgentOptions(
    allowed_tools=["Read", "Write", "Bash"],  # auto-approve these tools
    permission_mode='acceptEdits'  # auto-accept file edits
)

async def main():
    async for message in query(prompt="Create a hello.py file", options=options):
        print(message)

anyio.run(main)
```

Read, Write and Bash are now approved automatically. The list does not restrict Claude to those three tools. Other Claude Code tools stay available and fall through to `permission_mode` and `can_use_tool`, and blocking one requires `disallowed_tools`.